Late each afternoon, the per-request cost of a dispatch assistant for a plumbing company jumps sharply. It uses Claude Haiku 5.5 on the Messages API and carries a single conversation through every job of the day. The developer assumed cached history was too cheap to matter.

The jump comes from long context pricing. With Claude Haiku 5.5 on the Messages API, once a prompt passes 100,000 tokens, every token of the request costs 5 times as much, output included. Cache reads and cache writes count toward the 100,000, so a well-cached history still crosses the line.

The fix is compaction, which shortens a long conversation. Compact between tasks, here between one job and the next, before the prompt passes 100,000 tokens.